A developer using prompt caching on the Claude API may notice a miss yet have no clue which part of the request caused it. That is the situation without cache diagnostics, the feature that locates where consecutive requests differ. All that is visible then is a single count dropping to zero, which shows the symptom and nothing about the cause. The count in question is the response field `usage.cache_read_input_tokens`.